**Q: I assume Prosper Global picked Claude for feedback triage mainly because it was fast. Correct?**

No. Triage in CARM, Prosper Global's Community Accountability Reporting Mechanism, could touch safeguarding, and Nayid Orozco, the organization's AI Solutions and Delivery Manager, recalled that the first questions "were not about speed." In his words, "They were about data, responsibility and control." Prosper Global needed a provider that would not train on its data, that held inputs for as short a window as possible, and that could show real certifications instead of promises. Orozco said Anthropic's commercial terms, together with ISO 27001, ISO 42001, and SOC 2 certifications, "are what let us even start the conversation."